Helen, a research engineer, saw Claude Code's auto mode skip an action with `was not reviewed and did not run` and announce that it would try to compact the conversation. She waited, yet later actions still aren't being checked, and the wording has changed.

That pattern points to a failed compaction. The conversation remains too long for the classifier, the model that checks actions in auto mode. Later actions it can't check get one of two messages:

- a `gave no verdict (the conversation is too long for the check)` denial
- `Auto mode classifier transcript exceeded context window`

The remedy is identical for both. Helen shortens the conversation herself at the Claude Code prompt:

```text
/compact
```

If she had switched auto-compact off, she should turn it back on so that Claude Code compacts by itself next time.